**Worked example: an event planner's route through Claude Academy**

Priya plans events for a living and has never had a conversation with Claude. She opens "Claude for personal use" on Claude Academy, a collection built to help one person bring Claude into their thinking, learning, and everyday work from the first conversation onward.

Her first question is which of Claude's capabilities are relevant to someone in her job. Explore what Claude can do for you is aimed at people in her position, those new to Claude. She tells Claude that her role is event planner, and what comes back is a personalized guide to the capabilities that will matter for her work.

Next she wants to try a real task with her own vendor spreadsheet. Getting started with Claude matches this need, since it explains how to set up a task with one's own files and tools. It also covers what Claude can do and how to write a first prompt, both of which she still needs.

After some weeks of use, Priya looks for a more deliberate way of working. She turns to AI Fluency: Framework and foundations, which teaches effective, efficient, ethical, and safe collaboration with AI. The method it uses is the 4D framework, whose name comes from its four elements: Delegation, Description, Discernment, and Diligence.

This order was Priya's own choice, driven by the question she had at each stage.